**Q: Can I click the suggestions that pop up in Claude Code, or is it keyboard only?**

You can use the mouse when Claude Code is in fullscreen rendering. In that renderer, two suggestion lists react to the pointer: the command list that `/` brings up and the file list that `@` brings up. Move the pointer over a row and the row is highlighted. Click it and the suggestion is accepted.

Claude Code has two renderers, fullscreen and classic, and this mouse support belongs to fullscreen. If you are unsure which one your session is using, run `/tui` with no argument and it tells you which renderer is active.